A customer-managed key (CMEK) encrypts a Claude Platform workspace's data from your own key management service, such as AWS KMS, Google Cloud KMS, or Azure Key Vault. If that service can't be reached, what is already stored is unchanged. Once the key stops working, however, Anthropic can't decrypt what the key protects until the service can be reached again. Access to CMEK comes through Enterprise Frontier Safeguards, which is in beta, or Enterprise Data Controls.